**Deprecated `id` in delete responses and `data.id` in webhooks (Anthropic Python SDK)**

The generic `id` field in delete responses was deprecated across versions 2.21.0 to 2.24.0 of the Anthropic Python SDK in December 2026. Resource-named fields such as `skill_id`, `message_batch_id` and `telemetry_destination_id` took over, and Claude Tag delete responses received the same treatment. Version 2.21.0 also deprecated `data.id` in webhook event data and added named IDs such as `session_id`.

```python
# response from deleting a skill
deleted.id        # deprecated
deleted.skill_id  # resource-named field
```